Morgan Stanley, as of December 18, 2026, was building more of its controllers' expertise into AI agents across products, processes, and financial controls, while maintaining rigorous oversight, according to Anthropic. Controllers are the finance staff who trace information across systems to explain mismatched records at the monthly close. This work followed the firm's production agent for investigating breaks, developed with Anthropic using Claude Sonnet 4.6.